A page retrieved through the web fetch tool on Claude Platform can be older than the version currently published at its URL. The cause is result caching, which improves performance and cuts redundant requests. The caching is automatic, and its behavior may shift over time to suit different content types and usage patterns. When a user explicitly asks for fresh content, or the page changes rapidly, bypass the cache by adding `"use_cache": false` to the tool definition. Only `web_fetch_20260309` and later versions, including `web_fetch_20260318`, support that setting.